**Asking for a list of the right length**

The trivia widget that Kwame maintains for a science museum has room for three to five entries. His Ruby code asks Claude for famous numbers, counts the results, trims long lists and re-asks when a list is too short.

The Anthropic Ruby SDK lets him state the limits in the output format. In a structured output class, meaning a subclass of `Anthropic::BaseModel` that describes the JSON Claude should return, a list of nested models is declared with `Anthropic::ArrayOf`. Such a field can also carry `min_length` and `max_length`:

```ruby
class FamousNumber < Anthropic::BaseModel
  required :value, Float
end

class Output < Anthropic::BaseModel
  required :numbers, Anthropic::ArrayOf[FamousNumber], min_length: 3, max_length: 5
end
```

The element class goes in the square brackets, and the two bounds follow as keywords. Kwame then sends his request with `output_config: {format: Output}`.